**Our cluster pulls only from an internal registry. Can I pull, retag, and push the Claude Enterprise MCP tunnel images there?**

Running from your own registry is supported, but the way you copy matters: the copies must keep their digests. Work in this order:

1. Verify the tunnel stack release at its public addresses, before anything is copied.
2. Copy the release by digest with a digest-preserving tool. `crane copy` is one such tool.
3. Point the deployment at the copies. Docker Compose uses `PROXY_IMAGE` and `TUNNEL_CLIENT_IMAGE` in `.env`. Helm uses `imagePullSecrets` plus the `repository` values under `gateway.image` and `tunnel.client.image`.

The copying recurs. Each time you plan to upgrade the MCP tunnel stack, copy the new release's images into your registry first.